A follow-up typed to Claude one-on-one, like a request to list the routines (recurring posts) already set up or to stop one of them, can be sent as a plain message. Tagging Claude by name isn't required, because in a direct message with Claude Tag the @-mention is optional and the user may include it or leave it out.